**Q: Can the settings screen in my macOS app offer a toggle between Apple's local model and Claude without two separate code paths?**

It can. With Claude for Foundation Models (the beta Swift package for Apple's Foundation Models framework), Claude is one more provider behind `LanguageModelSession`. Calls to `respond(to:)`, streaming, guided generation and tool calling work as they do with Apple's on-device model or any other provider, so that code can be shared. What the toggle changes is the model handed to each session:

```swift
let model = ClaudeLanguageModel(
  name: .sonnet5,
  auth: .apiKey(ProcessInfo.processInfo.environment["ANTHROPIC_API_KEY"] ?? "")
)
let session = LanguageModelSession(model: model)
```

Pass the on-device model in that position when the user prefers it. The decision belongs to your app, and it is made one session at a time.